**Telling an upgraded agent when a run is called for**

Enabling dynamic workflows gives a Claude Managed Agents (beta) agent the ability to start workflow runs, in which many agents work in phases in the background, and the agent starts one when its prompt says the task calls for it. An agent coming from the `coordinator` type could not start runs before, so it needs such a line, for example "When asked to cross-check many sources, start a workflow run." Put the line in `system` and include it in the very `agents.update()` that sets `multiagent_20261001` and `workflows: {"type": "enabled"}`.